Overload and connection errors are the two kinds of failure that an application catches when its async tools, slow tools run in the background for the Claude Messages API, must survive longer than the SDK's own retries last. After catching one, the application sends the request again as long as calls are running. Each resend follows a delay, and the resending has a limit. Without this handling, a loop built like the one in Anthropic's tutorial ends once the final retry fails, and its cleanup stops the work.